A museum's marketing officer is choosing a first task to hand to an AI tool. A flashy campaign generator would impress her boss, while proofreading stacks of partner copy is the job she puts off every week. Nicole Judson, Influencer Marketing Manager at Miro, gave teams new to Claude Cowork a direct answer in Anthropic's Q&A: "Start with the task you dread most, not the one that sounds most impressive." For Judson that task was content review, which she described as high-volume, tedious and low in creative reward, and she said that is exactly where Cowork delivered. She had managed nearly 90 influencers across three events, and she said her Influencer Content Reviewer cut review time in half. By her rule, the museum officer would begin with the proofreading.